**`nobody has used this helper`**

When a remote server on a Linux SSH host logs `nobody has used this helper`, the host's unattended time limit has ended that server. That limit, set in `/etc/claude-desktop-ssh/settings.json` and supported from Claude Desktop 6.6395.0, stops the server and its Claude Code engines once Claude Desktop has been disconnected for the configured time. The line's location depends on timing: it appears in `remote-server.log`, but after a reconnection you need to look for it in `remote-server.log.old`.